**One approval, more than one webhook**

Imagine a platform that posts an internal message whenever a webhook about Enterprise Frontier Safeguards (EFS) reaches it from Claude Platform, skipping any event whose top-level `id` it has already seen. A single approval could still lead to two or more messages. Anthropic might send several events for one change, and their top-level `id` values differ, so nothing in the identifier links them together. Comparing the retrieved `programs.efs` value on the customer's user profile with the last one stored shows whether anything is new. The event involved is `user_profile.program_status_updated`.